**How does a `resource_link` look to Claude?**

*Agent SDK custom tool returning `resource_link` blocks. What does the model get from them?*

Text. A `resource_link` is one of the block types allowed in the `content` array of a Claude Agent SDK custom tool result. For each one, Claude is given a text block that contains three things from the link: its name, its URI, and its description.

Since those three values are what Claude reads, give the link a name and description that explain what it points to. If you want the content itself in the result, use a `resource` block, which carries the content inline in its `text` or `blob` field (`blob` is TypeScript only).